**claude.ai shows "Instructions" in one place and "Channel instructions" in another. Same field in the Claude Tag API?**

They are different things. **Channel instructions** is the claude.ai name for the `instructions` setting, the standing guidance that Claude reads in every session and one of the six Claude Tag settings. The shorter label, **Instructions**, refers to a Bundle's instructions, which sit outside those six.

The similar names can mislead: the API field is called `instructions`, yet its counterpart on a channel's page is **Channel instructions**. When you send `instructions` in the `settings` object of Update Slack Channel, you are changing the channel's text and not a Bundle's. The Claude Tag API is a beta that only Claude Enterprise organizations can use.